`output_config.effort` and the thinking configuration are rendered into the prompt on the Claude API, so they affect which prompt cache entry a request matches. A pre-warm request, the `max_tokens: 0` call that fills the cache ahead of users, should use the same values as its follow-up requests. With a different configuration, it can write an entry that real traffic never hits.